Hana is building a recipe app for iPhone and Mac that suggests substitutions when a cook is missing an ingredient. Her first plan was to run a small relay server whose only job would be forwarding questions to Claude. She would prefer that the app talk to Claude itself.

App Attest is the Claude API authentication method meant for an iOS or macOS app. It lets the app call Claude straight from the device. Hana registers her app, and App Attest gives it a short-lived access token, so she has no key to create or copy into the build.

The reach is specific: App Attest covers Messages and token counting, in one workspace of her Claude Console organization. Sending a cook's question to Claude and counting its tokens both fall inside that range, so the method fits her feature on both Apple platforms.